`client.beta.sessions.update` changes the spend cap of a Claude Managed Agents session, using the `budget` shape that `sessions.create` also takes. The `amount` is an integer string in cents, so `"500"` means $5.00. A budget can be attached only when the session is created, so this call adjusts an existing cap and cannot give one to an uncapped session. It needs the `managed-agents-2026-04-01` beta and `anthropic>=0.121.0` in Python.

```python
client.beta.sessions.update(
    session.id,
    budget={"type": "limit", "max_list_cost": {"currency": "USD", "amount": "500"}},
    betas=["managed-agents-2026-04-01"],
)
```